**Q: Am I right that Claude for Manufacturing has a second way to store rates because Cowork can't use environment variables?**

Yes. The plugin's storage rule puts commercial rates on "the encrypted/secret side of config." When the plugin runs in Claude Code, environment variables such as `MFG_LABOR_RATE` are that side. They remain supported, and they take precedence over the alternative, the plant profile route, in which the `onboarding` skill records the rates.

Cowork gives a plugin no such side to reach: it has no environment variables and no protected per-organisation store. Without the profile route, every Cowork quote would block on labor, burden and margin, and every morning report would leave downtime unpriced.